**Q: Hi! I asked Claude Code to add an alias to my `.zshrc` and it stopped to get my approval, even though I'd switched to `acceptEdits`. Are shell config files handled differently? Which others?**

They are. Claude Code keeps a list of protected files, and writes to them are prompted in `default` and `acceptEdits`, routed to the classifier in `auto`, denied in `dontAsk`, and allowed in `bypassPermissions`. The list includes:

- Shell startup files: `.bashrc`, `.bash_profile`, `.bash_login`, `.bash_aliases`, `.bash_logout`, `.zshrc`, `.zprofile`, `.zshenv`, `.zlogin`, `.zlogout`, `.profile`, `.envrc`
- Git files: `.gitconfig`, `.gitmodules`
- `.mcp.json`, `.claude.json`, and `.devcontainer.json`

Various package manager and build configuration files, such as `.npmrc`, are protected too. A `permissions.allow` rule in a settings file won't pre-approve these writes.